**Q: After changing the effort setting on our Claude API agent, the number of tool calls per task shifted. Is that a bug? I only meant to adjust reasoning.**

It's expected. Effort on the Claude API governs the total tokens the model spends, and that total covers three things: thinking, the text it writes, and tool calls. How the spending divides among them differs from one Claude model to another, so a split observed on one model won't necessarily carry over to the next.

In an agent loop, where the application keeps calling the model until a task is finished, the effort level usually changes how many calls the task takes as well. When you compare levels, track calls per task along with tokens.